Programmatic tool calling, where Claude calls your tools from code in a code execution container on the Claude API, is particularly useful in three situations:

- Large data processing: tool results are filtered or aggregated before they reach Claude's context.
- Multistep workflows: tools are called serially or in a loop without sampling Claude between calls, saving tokens and latency.
- Conditional logic: the code makes decisions based on intermediate tool results.